Amara builds internal utilities for a landscaping company. She wants Claude for Desktop to call her C# code and had begun hand-writing a loop that reads messages from standard input.

The C# SDK for the Model Context Protocol (MCP) replaces that loop. With the .NET 10 SDK or higher and the NuGet packages `ModelContextProtocol` and `Microsoft.Extensions.Hosting`, she replaces the contents of `Program.cs` with this pattern:

```csharp
using Microsoft.Extensions.DependencyInjection;
using Microsoft.Extensions.Hosting;
using ModelContextProtocol;

var builder = Host.CreateEmptyApplicationBuilder(settings: null);

builder.Services.AddMcpServer()
    .WithStdioServerTransport()
    .WithToolsFromAssembly();

var app = builder.Build();

await app.RunAsync();
```

The result is a basic console application that creates an MCP server with standard I/O (STDIO) transport. Her tools, functions the LLM can call with user approval, go in a separate class. Because the transport is STDIO, her code must never call `Console.WriteLine()` or `Console.Write()`, which would corrupt the JSON-RPC messages.